**Does the tool list need its own marker?**

For a community-garden planner, Claude gets tools that look up frost dates and plot assignments, plus lengthy instructions about planting advice. Both stay the same on every call. The developer wants both reused and wonders whether that takes two separate settings.

With prompt caching in the Claude API, one is enough. A request renders in a fixed order: `tools` -> `system` -> `messages`. A `cache_control` breakpoint marks the end of a cached prefix, which covers everything rendered before it. Since tools come ahead of the system prompt, a breakpoint on the last system block caches the two together.

```json
"system": [
  {"type": "text", "text": "<planting advice instructions>", "cache_control": {"type": "ephemeral"}}
]
```

The order has a second consequence. A different tool in the list changes bytes at the front of the prompt, which invalidates the cached system prompt as well.